**Recognizing Claude's first setup request**

When a connector's authorization server receives a request with `scope=ema_issuer:manage` and `redirect_uri=https://claude.ai/api/mcp/auth_callback`, an administrator has clicked **Connect** in Claude's auto-connect setup. The request also holds `response_type=code`, the registered `client_id`, the MCP server URL as `resource`, an opaque `state`, and a PKCE `code_challenge` with `code_challenge_method=S256`.

```http
GET /authorize?response_type=code
  &client_id=your-registered-client-id
  &redirect_uri=https://claude.ai/api/mcp/auth_callback
  &scope=ema_issuer:manage
  &resource=https://mcp.example.com
  &state=opaque-value
  &code_challenge=pkce-challenge&code_challenge_method=S256
```

This is the first step of express admin setup, part of Enterprise Managed Auth for connectors on Claude Team and Enterprise plans.